**Review comments: a pull request claiming faster Claude API calls**

The pull request description read: "Three latency changes in one diff: a shorter prompt, a fixed output shape and concurrent tool calls. Timed one request once, and it was faster than last week. Marking as a win."

**One request's timing doesn't establish a win.** It tells us about seconds and nothing about quality. The project's eval, our test tasks with a quality check, has to show that answers held. The output shape also changes what the model writes across a task, so it needs the whole eval as its measurement. Timing one request shape with a probe suits caching, a shorter prompt or a per-call setting.

**Last week is not a baseline.** Please rerun the current setup beside the changed one in a single run, interleaved on the same tasks, with a warm cache, from a client that sees what production sees.

**Please split the diff.** With one diff per change, we can tell the three effects apart. Tag each one:

- *measured*: timed, and checked on the eval
- *proposed*
- *quality not checked*: timed at most

Nothing here earns *measured* yet, since the eval hasn't run.

**Test alone, then combined.** Measure each change separately against the current setup. Afterward, measure the ones that helped together. Adding up the individual gains won't predict the combined result, because the effects don't simply sum.

**Give the counts.** The description should say how many tasks and how many runs support the before-and-after. A single run should be called indicative.